**The Java SDK handled the beta header at registration. Same for detaching?**

Q: I registered our bucket for Enterprise Frontier Safeguards customer-owned storage through the Java SDK without touching any headers. I figure the workspace attach and detach calls are covered too. Right?

A: No, those are a different kind of request. The Java SDK adds `anthropic-beta: efs-2026-10-01` by itself only on External Storage requests, which act on Anthropic's record of your bucket. Attaching and detaching are workspace requests that set `inference_data_privacy`, and the SDK leaves the header off them. You have to pass `efs-2026-10-01` to the SDK on each such call. The Python, TypeScript, C#, Go, PHP, Ruby, and Rust SDKs work the same way. Your credential and the `anthropic-version` header are still sent for you. Enterprise Frontier Safeguards (EFS) is in beta.